For each inherited Claude setting, a museum consortium's admin page offers a "view parent" link. The link works for most Slack channels, but it breaks on `#traveling-exhibits`, which all member museums share: fetching the parent returns `404`.

This is expected in the Claude Tag API, which is in beta for Claude Enterprise organizations only. A channel shared with a whole Slack Enterprise Grid (several workspaces under one company) can be stored under the Grid's Slack ID. Such a channel inherits any settings that an owner stored on the Grid itself.

A setting's source, which says where the value comes from, names those Grid settings as a `slack_workspace`. Get Slack Workspace still returns `404` for that source's ID, and the Grid itself isn't an API resource. The settings have to be looked up in claude.ai, so the page should send the admin there instead of showing an error.